Keeping code review from turning into the bottleneck was the goal behind one piece of internal tooling at League, a North American healthcare company that uses Claude. One of its principal engineers addressed the problem by sorting pull requests according to how large each change is and how much risk it carries. Anthropic's case study on League reports that a bot based on Claude performs this triage on every pull request.